Scientists working in an industry R&D team, at a contract research organization, or at any for-profit company should choose between Claude's standard Team and Enterprise plans, which can be compared at claude.com/pricing. The discounted Claude Team plan for scientists does not suit them, because it is for principal investigators and their groups at accredited universities and nonprofit research institutes.